# How to take a Claude Code plugin from local testing to release

These steps assume a Claude Code plugin in `./my-plugin`. A plugin is a directory of components such as skills and agents that Claude Code loads together.

**1. Review the manifest.** The manifest is `plugin.json`, stored at `my-plugin/.claude-plugin/plugin.json`. When you're unsure about a field, how a path must be written, or which directory something belongs in, look it up in the plugin manifest reference for Claude Code, which covers every field, path rule, and directory.

**2. Load it for one session.** The `--plugin-dir` flag loads a plugin without installing it. Point it at the plugin root, the folder that contains `.claude-plugin/plugin.json`:

```bash
claude --plugin-dir ./my-plugin
```

Try each component under its prefixed name, for example `/my-plugin:deploy` for a skill called `deploy`.

**3. Measure its effect on Claude.** A clean load tells you that the plugin loads, but it doesn't tell you whether Claude behaves as you intended. As the author, you write the eval cases, then run them with `claude plugin eval` in your shell. Each case runs with the plugin and without it, and the difference is scored. Use the results to judge how dependably the plugin directs Claude's behavior.

**4. Publish.** Version the plugin, place it in a marketplace, and submit it for review. These three actions make up publishing a Claude Code plugin.